Scope, compliance and budget are the subjects a user gets asked about before receiving architecture mappings and cost estimates for a move from Google Cloud Platform to Amazon Web Services. The clarifying questions are part of an interactive process that leads the user through the migration phase by phase. The claude.com marketplace plugin that works this way is Migration to AWS (migration-to-aws).